**Q: My backend's session record holds a PIN, and the Zoom CoBrowse SDK emits one too. I assume the backend value is the one to give the agent, since the server is normally the authority?**

Not here. According to the troubleshooting guide in the cobrowse-sdk skill of the Zoom plugin for Claude, the PIN delivered by the `session.on("pincode_updated")` event should be treated as the authoritative support PIN for agent entry, that is, the code the agent uses to join the customer's session. When a UI shows one PIN from the backend or session record and another from the SDK event, the agent can get `Pin not found` or `Cobrowse code not found`. Give the agent the value from `pincode_updated`.